**Reply ends mid-sentence, nowhere near my token cap**

*I counted the text Claude returned, and it's far shorter than `max_tokens`. Yet it just stops. Is the API miscounting?*

The count is right, and it includes something you left out. On the Claude API, thinking and answer text draw on one `max_tokens` limit. Check `stop_reason`: a value of `max_tokens` means that the two together reached it, so reasoning took the room that your answer needed.

A limit sized for the answer alone is often too small once Claude thinks about a hard request. If this request needed the reasoning, raise `max_tokens`. If it didn't, lower effort. With a large new value, the SDK may refuse a non-streaming call, in which case you stream the request.